# Worked example: a 30-minute inference token from a Claude API federation rule

A team wants jobs on any branch of one repository to exchange their JWT for a Claude API access token lasting up to 30 minutes. This is the body they send to `POST /v1/organizations/federation_rules`:

```json
{
  "issuer_id": "fdis_01SDCCSbTxrXDpWc1phhtcfK",
  "match": {"subject_prefix": "repo:my-org/my-repo:ref:refs/heads/*"},
  "name": "branch-inference",
  "oauth_scope": "workspace:inference",
  "target": {
    "type": "service_account",
    "service_account_id": "svac_01SDCCSbTxrXDpWc1phhtcfK"
  },
  "workspace_id": "wrkspc_01AbCdEfGhJkLmNpQrStUvWx",
  "description": "Inference from any branch",
  "token_lifetime_seconds": 1800
}
```

The first five fields are always required, and `workspace_id` is required here because `applies_to_all_workspaces` is not true. `description` (up to 2000 characters) and `token_lifetime_seconds` are optional, as are `attributes` and `applies_to_all_workspaces`.

The trailing `*` turns `subject_prefix` into a prefix match on the `sub` claim. Without it, as in `repo:my-org/my-repo:ref:refs/heads/main`, the comparison is exact. The field holds at most 1024 characters.

`oauth_scope` lists, separated by spaces, the scopes granted on the minted token. The team can manage this rule with an OAuth token, because `workspace:inference` and `workspace:developer` are the scopes available that way. Setting another scope, `org:admin` for instance, may need a Console session.

The value 1800 lies within the allowed 60 to 86400 seconds; omitting it would give 3600. Minted tokens are capped at `max(60, min(this value, 2 × remaining assertion validity))` seconds:

| Remaining assertion validity | Doubled | Cap |
|---|---|---|
| 1200 s | 2400 | 1800 s |
| 300 s | 600 | 600 s |
| 20 s | 40 | 60 s |

Reaching the full 1800 seconds takes at least 900 seconds of remaining assertion validity.